During code review for a plant-identification app, a one-line change adds `speed="fast"` to a Python SDK call to Claude Opus 5.5 so that care guides finish sooner. A curious reviewer leaves a comment: does this send the request to a different service, with different data retention terms?

It does not. The change turns on fast mode, which is the same Messages API endpoint with faster inference, offering up to 2.5x higher output tokens per second at premium pricing. Fast mode is eligible for zero data retention (ZDR), and ZDR applies regardless of the speed setting. A request at `"fast"` speed and one at `"standard"` speed are treated alike in this respect.

One qualification belongs in the reply to the reviewer: restrictions apply to Covered Models. The eligibility of fast mode holds subject to those restrictions, so the model in use still matters.